**Q: How do I add another resource, say a vault or a second agent, to the Linear × Claude Managed Agents quickstart and get its ID into my code?**

Each new resource in `managed-agents/linear` of anthropics/claude-quickstarts is one more file. That can be `memory_stores/<name>.yaml`, `vaults/<name>.yaml`, or another `agents/<name>.md`. Apply it with the `ant` CLI, naming only whichever of these directories exist in your project:

```bash
ant apply --yes agents environments memory_stores vaults
```

The command creates the resource and records it in `claude-lock.json`, the lock file that already holds the agent and environment IDs. To use the new ID in the bridge, read it in `src/resources.ts` the same way the agent's ID is read there.